The orchestrator strategy on the Claude Platform has one model delegate work to a worker model, and it can cut cost on routine work with a long cost tail. Anthropic tested a Claude Fable 5 orchestrator with one Claude Sonnet 5 worker on 10 problems from BrowseComp, a benchmark for browsing agents, that the model reliably solved. The delegated setup averaged $6.45 USD per run against $11.99 USD for Claude Fable 5 alone, about half. The delegated figures carry a measurement band of about 20%.